A genealogy service's agent writes down each family link it confirms, and the developer needs those notes uploaded even when the container is stopped mid-session.

For a self-hosted sandbox in Claude Managed Agents (beta), the Python SDK entrypoint does this by cancelling the worker's task on a stop signal. Cancellation lets `EnvironmentWorker` upload changed memory files and remove the memory store directories before it exits.

```python
import asyncio
import contextlib
import signal
from anthropic import AsyncAnthropic
from anthropic.lib.environments import EnvironmentWorker


async def main() -> None:
    async with AsyncAnthropic() as client:
        worker = EnvironmentWorker(client, workdir="/workspace")
        task = asyncio.create_task(worker.handle_item())
        loop = asyncio.get_running_loop()
        for signum in (signal.SIGINT, signal.SIGTERM):
            loop.add_signal_handler(signum, task.cancel)
        with contextlib.suppress(asyncio.CancelledError):
            await task


asyncio.run(main())
```

`handle_item()` runs as a task so that the handlers for `SIGINT` and `SIGTERM` have something to cancel, and `contextlib.suppress` absorbs the resulting `CancelledError`. Called with no arguments, the method reads the forwarded `ANTHROPIC_*` variables and authenticates with `ANTHROPIC_WORK_SECRET`.